A town's finance officer needs to show residents how this year's budget divides among departments, and then how that split has shifted over a decade.

These are two different relationships in the data-visualization skill from the Data Analyst plugin in Anthropic's knowledge-work-plugins repository. The single-year breakdown is part-to-whole composition, and the skill's best chart for it is a stacked bar chart. If the data is hierarchical, such as departments containing programs, a treemap is the listed alternative, and a waffle chart is another.

The decade view is composition over time, for which the skill recommends a stacked area chart. When the focus is on proportion, for example each department's share in each year, the skill offers a 100% stacked bar instead.